`filename` on the Compliance API's `claude_file_access_failed` activity is a deprecated field and should not be used. That activity, returned by `GET /v1/compliance/activities`, records a user being denied access to a file in Claude.ai. Its `filename` is always empty, because the file's display name is left out on purpose. The file itself is identified by `claude_file_id`, which the activity does carry.